Extracting form fields from a PDF does not require the extraction code to occupy Claude's context. In an example Agent Skill, the Python file `pdf/extract_fields.py` extracts the fields and stores them as JSON. The neighboring instruction file `pdf/forms.md` supplies the command `python ./extract_fields.py <input.pdf> <fields.json>` and says to run it from that directory. Claude can execute the program while its contents stay unloaded. This arrangement is called bundling executable scripts alongside instruction files.